**Deciding what Claude reads when an action fails**

An exception that escapes a browser action puts its own message in front of Claude, local paths included, since the SDK leaves them in place. This holds for drivers written for the beta browser toolset in the Python and TypeScript SDKs, which runs Claude's browser use tool. To choose the wording, catch exceptions inside each action and replace them with a message of your own. The replacement exception is `ToolError`: use `raise` in Python and `throw` in TypeScript.